Error recovery best practices for Claude Messages API streams come down to two items. The first is to use SDK features, relying on the SDK's built-in message accumulation and error handling capabilities. The second is to handle content types, since a message can hold multiple content blocks (`text`, `tool_use`, `thinking`). Tool use and thinking blocks cannot be partially recovered, and streaming can resume from the most recent text block. Streams with structured outputs or strict tools are an exception: after an interruption they are discarded and requested again.